`tool_use_id`, the field in a Claude Managed Agents `user.tool_confirmation` event, holds an event id. Specifically, it is the `sevt_...` id of the `agent.tool_use` event that is waiting for approval. A client takes the value from `stop_reason.event_ids`, the list the session supplies when it stops with `requires_action`. The setup guide for the assistant-ui × Claude Managed Agents quickstart includes this detail among its gotchas.